**`CLAUDE_CODE_USE_BEDROCK` and `CLAUDE_CODE_USE_VERTEX` with a gateway**

`CLAUDE_CODE_USE_BEDROCK=1`, paired with `ANTHROPIC_BEDROCK_BASE_URL` pointing at an LLM gateway, connects Claude Code in the Amazon Bedrock format. `CLAUDE_CODE_USE_VERTEX=1`, paired with `ANTHROPIC_VERTEX_BASE_URL`, does the same for Google Cloud's Agent Platform, whose variable names keep the `VERTEX` spelling from its former name, Vertex AI. With either pair set, Claude Code adopts that provider's model IDs, request fields, and defaults.

```bash
export CLAUDE_CODE_USE_BEDROCK=1
export ANTHROPIC_BEDROCK_BASE_URL=https://gateway.example.com
```